A graduate student in technology policy is puzzled by an apparent conflict: catching misuse of an AI system seems to require that the provider keep what users send. She wonders whether any offering claims to avoid that trade.

Anthropic makes that claim for Enterprise Frontier Safeguards (EFS). It says EFS provides "state-of-the-art detection of sophisticated misuse" while remaining compatible with zero data retention (ZDR). EFS was developed with more than 100 customers and with cloud partners including AWS. The need behind it, in Anthropic's account, comes from many customers in regulated industries like financial services and healthcare, who must prevent misuse of AI without giving up control over where their data is stored or who has access to it. The mechanism is automated safety monitoring that analyzes data stored directly on infrastructure the customer controls.